Limited hours and a generational split in channel preference are the service gaps named in Anthropic's case study on SK Telecom's adoption of Claude. The traditional call centers run only 9-6, Monday through Friday. Younger customers gravitate toward chat, whereas older ones prefer the phone. These gaps put pressure on a reputation that SK Telecom earned through rapid responses and regional call centers that accommodate different dialects and cultural nuances.